Thinking and summary text share one token allowance when the Claude API compacts a conversation on demand (beta header `compact-2026-09-04`). Tokens spent on thinking reduce what remains for the summary, so the allowance needs room to spare, and a call that reaches it returns no summary. A request to `claude-opus-5-6` should allow at least 16,000 tokens. The parameter that sets this cap for the whole call is `max_tokens`.